Fatima maintains a popular plugin and publishes a patch for an old version line after her newer release. She fears that marketplaces following her releases will now roll users back to older code.

Marketplaces using the `bump-plugin-shas` GitHub Action from anthropics/claude-plugins-community won't. For entries flagged `releases-only`, which follow the latest published GitHub release instead of `HEAD`, bumps are forward-only. A "latest" release that is not ahead of the current pin is refused, whether it results from a chronological back-patch like Fatima's or from a deleted release.

A maintainer who wants no movement at all uses `freeze-shas`, a hard hold at the current commit SHA. It takes precedence, so a name in both lists stays frozen. A `releases-only` entry, by contrast, still bumps automatically once the developer cuts a release that is ahead of the pin.